So that counsel is not surprised by a launch, Anthropic's product-legal plugin offers an agent, launch-watcher, that watches the launch tracker and flags anything that looks like it will need review. That offer is fourth of five wrap-up steps. Before it come confirming the calibration table with the user, prompting for a research connector, and proposing a first pass on the week's launch calendar. After it comes a note on changing the configuration. The sequence closes the plugin's cold-start-interview skill.